Chess coaching is the whole purpose of a small iPad and Mac app that calls Claude and uses App Attest. Its two developers want a stronger model to explain long endgame plans and are unsure which models an app like theirs may call.

On January 5, 2027, Claude Platform opened two more options: iOS and macOS apps that use App Attest became able to call Claude Opus 5.6 and Claude Fable models. The change covered those two operating systems and apps using App Attest.

Anthropic recommends Claude Opus 5.6 (`claude-opus-5-6`, $4 per million input tokens and $20 per million output tokens) as the starting point for most workloads. Claude Fable 5.2 (`claude-fable-5-2`, $8 and $40) is meant for demanding reasoning and long-horizon agentic work. Organizations that use zero data retention should check the data retention requirements before choosing either model.